In Anthropic's webinar "Building your first workflow with Cowork," one topic is labeled "Cowork basics." This part gives a simple explanation of three elements of Cowork, namely connectors, skills and plugins. It also addresses the choice between two ways of working with Claude, explaining when to use Cowork and when to use Chat.